`sandbox.excludedCommands`, the Claude Code setting for running particular commands outside the sandbox, is the right key for rootless Podman and Buildah. The other candidate, `sandbox.allowNestedUserNamespaces` (Linux and WSL2, Claude Code v2.1.305 or later), lets sandboxed commands create user namespaces, but the sandbox stops Podman and Buildah in other ways too. Turning that key on would loosen Bash sandboxing, so that code can end up running outside the sandbox, without removing those other obstacles.